**The `io.modelcontextprotocol/skills` extension identifier**

`io.modelcontextprotocol/skills` identifies the Skills Extension of the Model Context Protocol (MCP), described in SEP-2640, a proposal created on 2026-04-23 that is now Final and retained as a historical record. A server that declares this extension takes on an obligation: it MUST implement `skills/list`, the method that returns the skills it serves. Skills are directories of agent workflow instructions, each with a `SKILL.md`. The obligation concerns the method rather than its contents, since the result MAY be empty.